**What schedule should I give Claude Tag so it triages incoming requests as they arrive?**

None, because automatic triage in Claude Tag is a standing role and not a scheduled job. Begin your message with "remember for this channel". That phrase saves the instruction to channel memory, so it applies to everyone's threads:

```text
@Claude remember for this channel: when someone tags you on a request, check whether it duplicates something already reported, answer it directly if the answer exists, and otherwise route it to the right owner with a one-line summary.
```

From then on, Claude answers, deduplicates, and routes requests as they come in. The role acts when someone tags Claude, so add a weekly rollup to sweep up posts that didn't.